**`claude_science_featured_connectors_default_changed`**

`claude_science_featured_connectors_default_changed` is an update type within a `ClaudeOrganizationSettingsUpdated` activity, returned by the Claude API's `GET /v1/compliance/activities`. It records a change to the organization-wide default for featured connectors in the standalone Claude Science desktop app. The boolean states whether featured connectors not set individually are on for members. Null means no organization-wide default is set, so the plan default applies. In this example, the null `current_value` shows that the change removed the default.

```json
{
  "type": "claude_science_featured_connectors_default_changed",
  "current_value": null,
  "previous_value": true
}
```